Moments after finishing setup, a veterinary researcher named Luis asks Claude to search PubMed for studies on feline kidney disease. Claude can't reach the database, and Luis suspects that he made a mistake.

He has just added Claude Science, a set of plugins and interactive viewers for analyzing data, searching the literature, and exploring results in a chat, including the **Claude Science: Life sciences** set that connects Claude to PubMed. When Claude can't yet reach a website or database after setup, the first remedy has two parts: wait a few minutes, and start a new chat.

Luis takes a short break, opens a fresh chat, and asks his question there. If Claude still can't reach the database after that, the Claude Science troubleshooting guide is the next place to look.